An IT administrator, Beatriz, supports two hundred engineers on a seat-based Enterprise subscription. After an update, several of them wrote in to say that Claude Code was starting on a different model than before, though nobody had picked one. She wanted to know whether something was misconfigured.

The change was intended. Claude Code 2.1.251 (August 28, 2026) changed the default model for seat-based Enterprise subscriptions to Opus 5, matching other premium plans. That item concerned the default model for seat-based Enterprise specifically.

Beatriz asks the engineers to run `claude --version`; a result of 2.1.251 lines up with the move to Opus 5. She adds a line to her internal help page saying that Opus 5 became the plan's default in that release, and that `/model` opens the picker for anyone who wants a different model.